`scripts/sequence_profile.py` is the script bundled with binder-gauntlet, Anthropic's skill for validating designed protein binders in the anthropics/life-sciences repository. It uses the standard library only and sits at this path:

```
${CLAUDE_SKILL_DIR}/scripts/sequence_profile.py
```

Input is one or many sequences, given as a FASTA file or with `--seq`. Output is one row per design, as CSV or with `--json`. The table covers size, pI and net charge, GRAVY, A280 measurability, cysteines, liability motifs with their positions, hydrophobic and charged windows, and candidate protease sites.